**Q: What maturity levels do MCP extensions have, and does sign-off move to someone else as they mature?**

Each Model Context Protocol (MCP) extension sits at one of three lifecycle stages: **Experimental**, **Beta** or **Stable**. Beyond those stages, an extension may later be promoted into the core specification.

An extension's stage decides three things: which changes are allowed, who approves them, and what implementers can expect. On your second question, the approver is the same throughout. The Extension Maintainer approves changes at the Experimental, Beta and Stable stages alike. What differs is how freely the protocol may change, from any change without notice at Experimental to changes only with a new core protocol revision at Stable.

The lifecycle is described in full in SEP-3392: Extension Lifecycle.